Ngozi, an analytics engineer at a grocery chain, is wary of explanations that arrive without the query behind them. Her company's metrics are defined in a lakehouse, but a new loyalty dataset sits in a separate warehouse and hasn't been modeled yet.

Two Claude Cowork connectors cover her setup, and both are added under Customize → Connectors. The Databricks connector lets Cowork read the semantic layer and run SQL against the lakehouse, so the answer to a data question comes with the query. That handles questions about the metrics already defined there.

The Snowflake connector is optional. It is useful for querying the warehouse directly when the answer isn't in the semantic model yet, which describes her loyalty data. A team whose questions are all covered by its semantic model can leave Snowflake out. Ngozi controls permissions and access for both connections.